**Incident review: three days without the morning digest**

*System.* A daily digest is produced by a scheduled deployment in Claude Managed Agents (beta, `managed-agents-2026-04-01`), which starts an agent session on a cron schedule. The deployment references an environment and a vault.

*What happened.* During a cleanup on Monday afternoon, the vault was archived. Tuesday's trigger could not create a session, so it recorded a failed deployment run with `vault_archived_error`. The platform treats this as an unrecoverable session-creation error, like `environment_archived_error` and `vault_not_found_error`, and it paused the deployment. Nobody noticed until Thursday afternoon.

*Diagnosis.* The deployment's `paused_reason.error.type` read `vault_archived_error`, matching the `error.type` of the failed run. That field states why session creation was rejected; besides the three values above, it can hold `agent_archived_error`, `session_rate_limited_error` or `unknown_error`, among others.

*Repair.* We updated the deployment to use another vault, then unpaused it from the Python SDK:

```python
client.beta.deployments.unpause(deployment.id)
```

Unpausing cleared `paused_reason`, and the schedule resumed with Friday's occurrence. The platform does not backfill triggers that were missed during a pause, so the digests for Wednesday and Thursday were never generated automatically.

*Follow-up.* We had no alerting, although the platform pushes the needed signals as webhooks, with no polling required. `deployment_run.*` events report when a scheduled run starts, succeeds or fails, and `deployment.*` events report when a deployment is created, updated, paused, unpaused, archived or deleted. Our new handler reads the run ID from `data.deployment_run_id` and fetches the record with `client.beta.deployment_runs.retrieve(run_id)`. One limit applies to testing this alert: manual runs produce no `deployment_run.*` events, so only a scheduled run exercises that path.